How many requests in a Claude batch are still being processed, and how many have succeeded, errored, been canceled or expired, can be read from five counters on the batch object. A freshly created two-request batch reports `"processing": 2`, while `succeeded`, `errored`, `canceled` and `expired` each show `0`. The Message Batches API groups these counters under the `request_counts` field of the Message Batch.